A bundled local connector is a connector inside a Claude plugin that runs a program on a machine, such as your computer or one in the cloud, instead of reaching a service over the internet. It works in Claude Code and in a Cowork session that runs on your computer in the desktop app. It doesn't work in chat. The plugin's page marks it **Runs in each session** or lists it apart from the plugin's other connectors.